Time spent waiting on a retry says nothing about Claude, and neither does an infrastructure error, a tool that is broken or a response that got truncated. All four originate outside the model. An eval that stores any of them alongside genuine model results, in one undifferentiated column, ends up reporting plumbing behavior as if it were model behavior. This mix-up is called conflation, and it is the central failure mode to look for when reviewing the harness, meaning the code that surrounds the model call.